The quality-clauses reference file of the supplier-quote-request skill, part of the Claude for Manufacturing plugin, sets out a clause list with nine entries. A quality clause is a requirement a supplier must meet to be allowed to ship a part. The nine are certification, material certification, first article inspection, PPAP submission (the automotive production-part approval package), certificate of conformance, right of access, change notification, record retention and lot traceability. For each clause, the file's table states what it obliges the supplier to do.